**Doubling an agent's turns more than doubles its cost**

When an uncached Claude agent takes twice as many turns, the bill grows far more than twofold, since task cost tracks roughly the square of the number of turns. The cause is repetition: each request repeats the system prompt, tool definitions and whole history, so the opening turn of a 40-turn task is transmitted 40 times. Because this pattern is the default for agentic work on Claude Platform, prompt caching should be turned on ahead of any other cost lever.